Asked to estimate the work of moving an AI agent to a different model vendor, a backend engineer assumes the rewiring will consume most of the schedule. She checks how the effort split for a team that had already done it.

At Bubble, the no-code app development platform, the split went the other way. In Bubble's Claude customer case study, AI Engineering Lead Zachary Tessler said: "Our agent is built in langchain and langgraph, so migrating from other models over to the Claude API itself was a minimal amount of work." The bigger investment was the evaluation suite, Bubble's internal tests that checked each model swap against quality, latency and cost to make sure nothing regressed. Tessler's account is tied to an agent built in LangChain and LangGraph, so the engineer should check whether her own setup is comparable.